A vinyl-record marketplace prices a seller's collection by looking up recent sales for each album, and every lookup costs a full trip through Claude Opus 5.5. The developer wants one script to run them all and return only the totals, and the pull-request template asks her to note the data-handling status of any new API feature.

Programmatic tool calling fits: Claude writes code that calls her tools inside a code execution container. She enables it on the Messages API with the code execution tool, version `code_execution_20260120` or later.

For the template, both answers are "not eligible." Programmatic tool calling is not eligible for HIPAA, and it is not eligible for zero data retention (ZDR) either. The two statuses apply to `/v1/messages` requests that use the `code_execution` tool. Container data is retained for up to 30 days.